**I'm building a two-way Claude Code channel but I haven't wired up a chat platform yet. Can I see both directions working from a terminal?**

You can, with curl alone. The `webhook.ts` example for Claude Code channels (research preview; a channel is an MCP server that pushes events into a session) serves two paths on its local HTTP listener. `GET /events` is the outbound side: it keeps a server-sent events (SSE) stream open and writes each outgoing message as `data:` lines, so `curl -N` shows Claude's replies and permission prompts as they happen. `POST /` is the inbound side, where you send chat messages, and where a check for permission verdicts runs before text is forwarded to Claude.